**Does a request hook on the self-hosted Agent Proxy only see HTTPS traffic on port 443?**

No, its reach is wider than that. The request hook, an optional executable named `request` that can block or answer requests, runs on requests to hosts other than `api.anthropic.com`, on any port. Requests addressed to IPv4 addresses are covered, and so are plain HTTP requests. The proxy decrypts every connection that the hook covers.

One detail matters for nonstandard ports: on a port other than 443, the self-hosted Agent Proxy counts a tunnel as plain HTTP unless the client opens it with a TLS handshake. Requests to `api.anthropic.com` are the exception, and the hook doesn't run on them.